An organization that already uses Claude Code has to decide where each piece of its institutional knowledge should go. The candidates are a hook, a skill, and CLAUDE.md, and the decision is made for each piece of knowledge. How to make that choice is among the learning outcomes of the Claude Academy course "The AI-native SDLC playbook", where SDLC stands for software development lifecycle.